A data engineer at a market-research firm already has interview audio loaded into memory in Python. She needs the exact call that converts it to text, so that the text can go on to Claude for follow-up questions.

The Claude Cookbook's Deepgram notebook, published April 10, 2024, does this with the `deepgram-sdk` package in two statements, one for the settings and one for the request:

```python
options = PrerecordedOptions(
    model="nova-2",
    smart_format=True,
)
response = deepgram.listen.prerecorded.v("1").transcribe_file(payload, options)
```

Here `deepgram` is a client made with `DeepgramClient(DG_KEY)`, where `DG_KEY` is her Deepgram API key, and `payload` is a `FileSource` of the form `{"buffer": buffer_data}` containing the audio bytes. The `model="nova-2"` setting belongs to Deepgram's transcription options. The Claude model is chosen separately, in the notebook's later `client.messages.create` call.